**Where work sent to the background actually runs**

Hana, a game developer, hands Claude Code a long task to run behind the scenes and assumes it lives in the terminal window she typed in. She plans her network setup around that window.

Claude Code background agents don't run inside the terminal that dispatched them. They are hosted by a supervisor, a per-user process that starts on demand and outlives the shell. It hosts every session started through any of these:

- `claude agents`
- `--bg`
- `/background`

This matters for Hana's network setup. All her terminals share the one supervisor, and it inherits the environment of whichever shell starts it first. Proxy and certificate variables meant for background agents therefore belong in the `env` block of `~/.claude/settings.json` or in managed settings, not in a single terminal's exports.